**Orchestrator metrics for `spawn-runner` slots**

Orchestrator metrics were added to the Claude Code self-hosted runner in version 2.1.348, released December 15, 2026. They covered two conditions. One was the moment when every `spawn-runner` hook slot was busy. The other was failures that could not be reported to Anthropic. Both became visible to operators through these new metrics.